**Q: Which methods read and change state on the PHP tool runner, and are there side effects I should know about?**

Three methods matter on the beta tool runner in Anthropic's PHP SDK, which runs Claude's tool calls and manages the conversation. `getParams()` reads the state, while `setMessagesParams()` and `pushMessages()` modify it. You create the runner with named arguments and iterate it with `foreach`, where `$getWeather` is your tool:

```php
$runner = $client->beta->messages->toolRunner(
    maxTokens: 1024,
    messages: [
        ['role' => 'user', 'content' => 'Give a detailed weather report for every major US city.'],
    ],
    model: Model::CLAUDE_OPUS_5_6,
    tools: [$getWeather],
    maxIterations: 10,
);

foreach ($runner as $message) {
    // Read or modify state here.
}
```

The side effect belongs to both setters. Calling either one in the loop stops the runner from automatically appending that turn's assistant message and tool results, and the conversation proceeds from the state you set.